"Remote Control isn't available for your organization due to its compliance policy" was the message Claude Code showed before v2.1.267 to organizations with the HIPAA configuration applied. Remote Control, the feature that links a phone or browser to a local Claude Code session, is off by default under that configuration. Since v2.1.267, the same situation has produced "Remote Control is disabled by your organization's policy".